# Incident playbook: a Claude Enterprise sign-in may be stolen

A member reports a lost laptop that was signed in to Claude. The organization has its own IP allowlist (beta), which owners or primary owners set up to restrict covered apps to specific IP ranges for everyone, owners too.

**What the allowlist already does.** Whoever holds the sign-in is shut out of your organization in the covered apps while connecting from an unlisted address. Signing in remains possible, and so does using a personal account or another organization.

**What it leaves running.** When a user is blocked, work in progress is not halted:

- A task that Claude is working on in a chat may go on for as long as 24 hours. From outside the list, the user can neither open nor control that chat.
- Cloud scheduled tasks go on starting runs, on schedule or on GitHub events, indefinitely. That holds for Cowork, the unified Claude experience, and Claude Code cloud scheduled tasks. The Claude apps won't let the user open or change them from outside the list.

**Step 1: contain the one account.** To end new scheduled runs for this member, either remove them from the organization or strip any custom roles that grant them the scheduled tasks permission.

**Step 2: widen the response if several accounts are involved.** An owner can halt new runs for all members. In claude.ai, open **Organization settings**, go to the Capabilities settings page, find the **Remote sessions** section, and turn off **Scheduled tasks**.

**Step 3: record the gap.** Scheduled tasks belonging to Claude in Slack can keep running after that setting is off.